**Document Components in the S&P Global Tear-Sheet Skill**

The tear-sheet skill belongs to the S&P Global partner-built plugin in the GitHub repository anthropics/financial-services. It produces a tear sheet, a short company profile, as a Word document built by a generated Node.js script that uses docx-js. The skill supplies a fixed set of component functions and constants and tells Claude to copy all of them into that script.

Each structural element has its own function. Claude calls `createHeaderBanner(...)` rather than assembling banner paragraphs and tables by hand, and it calls `createSectionHeader(...)` for every section title, never setting paragraph borders manually. The result of `createFooter(date)` goes to the Document constructor's `footers.default` property.

All tabular data passes through `createTable(...)`, including financial summaries, trading comps, M&A activity, relationship tables and funding history. M&A activity tables in the IB/M&A template receive an extra option:

```javascript
createTable(headers, rows, { accentHeader: true })
```

Tables without numbers, such as relationships or ownership, still render correctly, because only cells holding numeric values are right-aligned.

The functions exist to remove recurring Word formatting faults. Using `ShadingType.CLEAR` everywhere prevents black-background tables. Placing `border.bottom` on the header paragraph itself does away with separate horizontal-rule paragraphs, as this part of `createSectionHeader` shows:

```javascript
    border: {
      bottom: { style: BorderStyle.SINGLE, size: 1, color: COLORS.TABLE_BORDER },
    },
```

Key-value tables in the header are held to `borders: none`, bullets are limited to the `•` character, and the supplied footer structure prevents missing footers.